Two minutes after launching a deep cloud review, a student on a Pro plan notices she is on the wrong branch and cancels it. She hopes the aborted attempt didn't cost one of her three free tries.

It did, if the cloud session had started. Claude Code's ultrareview (`/code-review ultra`, a research preview) counts a run from the moment its cloud session begins. A review that is stopped early, or that fails to complete, still consumes a free run, and the 3 free runs on Pro, Max, and Ultra are a one-time allotment per account. Paid reviews are treated differently: a review billed to usage credits is charged only for the portion that actually ran. Before confirming the launch, she should check that the branch or pull request is the one she means to review.